**Worked example: primed reasoning at Netomi for a brand with about 4,000 products**

Netomi's Agentic Digital Experience (ADX) adapts a brand's website to each customer during a visit. One technique behind it is primed reasoning, in which a model works through much of the brand's complexity ahead of time. Netomi Founder and CEO Puneet Mehta illustrated it with a brand Netomi works with that has about 4,000 products. His description can be followed in four steps.

1. **Reason once, in advance.** The reasoning for this brand of roughly 4,000 products happens a single time. Mehta named Claude Fable 5.2 as among the models Netomi uses for this advance work.
2. **Keep the conclusions.** The results go into Netomi's digital world model, its structured graph of the brand.
3. **Serve customers from the prepared work.** As people browse, Netomi's stream-based agentic runtime, the component that follows a visit as it unfolds, draws on what was prepared. Live reasoning is reserved for whatever is actually changing.
4. **Reason again when a product is added.** When a new product comes in, the reasoning happens again.

The trigger for repeating the work in this example is the arrival of a new product, and the arrival of another customer does not call for it. Mehta's reasoning is that much of what a model needs to understand about a brand does not differ from one customer to the next, so there is no need to reason through it billions of times. He gave a sense of the scale involved by noting that Netomi was bringing ADX to one of the largest banks in the world, whose website alone receives more than 10 billion visits a year.